**What goes in LiteLLM's config so it accepts Entra ID tokens from Claude Desktop?**

This setup needs a LiteLLM Enterprise license, a database, and a master key. With those in place, merge the following into `config.yaml`:

```yaml
environment_variables:
  JWT_PUBLIC_KEY_URL: https://login.microsoftonline.com/YOUR_TENANT_ID/discovery/v2.0/keys
  JWT_AUDIENCE: YOUR_CLIENT_ID
  JWT_ISSUER: https://login.microsoftonline.com/YOUR_TENANT_ID/v2.0

general_settings:
  enable_jwt_auth: true
  litellm_jwtauth:
    user_id_jwt_field: oid
    enforce_rbac: true
```

Swap `YOUR_TENANT_ID` for the Directory (tenant) ID and `YOUR_CLIENT_ID` for the Application (client) ID from your Entra app registration. GCC High and DoD tenants use `login.microsoftonline.us` as the host.

Never drop `JWT_AUDIENCE`, since without it LiteLLM accepts tokens issued to any application in your tenant. LiteLLM also rejects users who have no LiteLLM user record, so each person needs one. LiteLLM's JWT-based Auth guide has the full configuration.